**Default Foundry sign-in in Claude Desktop on 3P: what do users see, and what must I enable in Entra?**

The default is the device-code flow, which runs when `inferenceFoundryAuthFlow` is `device-code` or unset. Claude Desktop on 3P shows the user a code to enter at microsoft.com/devicelogin, where the user approves access.

For this flow, the Entra ID app registration must have **Allow public client flows** enabled. If you would rather leave that setting disabled, set `inferenceFoundryAuthFlow` to `browser`, which works without it but needs `http://127.0.0.1/callback` registered under **Mobile and desktop applications**.